For months, a gym owner's morning brief listed new membership leads. This week it stopped, and she wants to know what could have gone wrong with the link between her signup tool and Claude.

The Zapier reference in the build-connector skill of Anthropic's Small Business plugin names three ways a Zapier connection breaks. First, the owner may have disconnected the app account inside Zapier, which breaks every call using that connection at once. Second, Zapier may have deprecated a trigger or action version, usually with notice in its changelog and nowhere the owner looks. Third, the task limit may have been reached, which can block calls silently depending on the owner's plan settings. The gym owner's useful questions follow from that list: whether she unlinked the account, whether the action version changed, and whether her plan ran out of tasks.